**I'm new to the Claude Console. My Cloud Storage bucket passed its test, so where do I click to make a workspace use it?**

The setting lives on the workspace's **Data retention** page. For customer-owned storage with Enterprise Frontier Safeguards (in beta), do this:

1. Open the Data retention page for the workspace.
2. Select the **Enterprise Frontier Safeguards** card.
3. Choose your bucket under **Sealed Safety Data storage**.
4. Save the workspace.

On Claude Models on Google Cloud (Anthropic managed), also pick a bucket under **Safety Case and Transcript storage**, or the save fails. Repeat the steps for every workspace that should use the bucket. Should Anthropic refuse the bucket when you save, get in touch with your Anthropic account team before connecting a different one.